**Flattening a tool loop for the Batch API**

The Batch API is the Claude API cost lever for responses that nobody is waiting on. A workload built as a tool loop can still use it through flattening: the application pre-fetches the inputs that the tools would have supplied and sends everything as one request. Flattening is done only if necessary. The lever is skipped in two cases: a user is waiting for the answer, or the flattened form changes how the model reasons.